A language-school app sends quick vocabulary questions to `claude-haiku-5-5` and lesson planning to `claude-opus-5-6`, both through the Messages API. Its class roster tools run on a Model Context Protocol (MCP) server inside the school's network, and the developer fears that only one of the two models will be able to reach them.

MCP tunnels on Claude Platform fit both paths. A tunnel connects a workspace to private MCP servers, and the Messages API on the Claude API supports it for all models, at research preview status. Each request lists the server's tunnel URL in `mcp_servers`, carries one of the beta headers `mcp-client-2026-11-21`, `mcp-client-2026-09-15` or `mcp-client-2025-11-20`, and is made in the tunnel's workspace.

Access is requested at https://claude.com/form/mcp-tunnels. The preview has no uptime, support or continuity commitment, and it depends on Cloudflare, which makes no availability commitment for the transport.